**`input_required` and what the client does with it**

`input_required` is the MCP Tasks status signalling that a Model Context Protocol server needs client input before a long-running task can continue. On seeing it, the client takes three steps. It reads the `inputRequests` map, which holds the server's outstanding requests such as elicitations. It presents those requests to the user or the model. It then submits the responses with `tasks/update`.